Session metadata keys that a self-hosted Claude Managed Agents server forwards to get short-lived gateway tokens are fixed once the session exists. Set them when you create the session. Any later update that adds, changes, or removes one of those keys returns a `400` error. The restriction applies if your server forwards metadata keys for this purpose.